After practicing individual techniques on short exercises, a customer support engineer now has to write a long, complicated set of instructions for an actual product, and she is unsure how to bring those techniques together. Her company builds on Google Vertex. The course for her is "Real world prompting," third in Anthropic's GitHub repository anthropics/courses. It teaches how to incorporate prompting techniques into complex, real-world prompts, and in the suggested order it follows the Prompt engineering interactive tutorial. A Google Vertex version of the course also exists. It is kept on the repository's `vertex` branch, in the `real_world_prompting` folder:

```
https://github.com/anthropics/courses/tree/vertex/real_world_prompting
```

She can open that address for the Vertex version and, once finished, continue to the fourth course, Prompt evaluations.